**Amazon Bedrock endpoints reject identity-provider tokens**

A token from Okta, Microsoft Entra ID or another OpenID Connect provider isn't accepted by Amazon Bedrock directly, and sending it to a VPC endpoint gets the same rejection. For Claude Desktop on 3P, this leaves two paths. With no proxy available, the fitting choice is in-app AWS sign-in. With a proxy that validates the tokens, identity provider sign-in works (Claude Desktop 2.7032.0 or later), and the proxy's address has to be set in `inferenceBedrockBaseUrl`.